Strict signatures run through a PHP furniture-assembly helper: one method promises to return a chat message, another promises to accept one. Both began failing with type errors on the day the Claude SDK was upgraded, although the objects look like ordinary messages.

In Claude's PHP SDK for API version `2026-10-21`, no object is a `MessageParam` any more. Messages are instances of three role classes in `Anthropic\Messages`, so PHP throws a `TypeError` wherever a parameter type or a return type names `MessageParam`. The repair is a union type listing the three classes:

```php
// Before
function send(MessageParam $message): void {}

// After
function send(UserMessageParam|AssistantMessageParam|SystemMessageParam $message): void {}
```

A return type takes the identical `UserMessageParam|AssistantMessageParam|SystemMessageParam` declaration.